Kwame, an administrator at a publishing house, removed a retired supplier's site from Claude's permitted hosts and adjusted several other settings in the same edit. Later, an editor's Claude tab could still open that site.

Claude Desktop on third-party (3P), from version 20.3155.0, normally applies a changed `allowedEgressHosts`, the egress allowlist, without a restart. The exception covers Kwame's case. When the configuration comes from the Enterprise Admin Console or a bootstrap server and another changed setting needs a restart, the new list waits for that restart too. A removed host stays open until then, so the editor has to restart the app.

Kwame should also check versions. Before Claude Desktop 20.3155.0, any change to the list from the Enterprise Admin Console or a bootstrap server waits for the restart, even when nothing else changed.